**The lunch break that outlasted the server's copy**

A user of a business-plan builder leaves a long draft paused and returns later. The app's attempt to continue returns an `error_code` beginning with `thread_`, and the developer doesn't want to discard the draft.

For Resumable Messages (beta, header `resumption-2026-10-08`) on a Claude API message thread, such a code is handled by the thread error table, with additions. To resume with the full conversation, either in a new thread or without `thread`, the request includes:

- `system` and `tools`
- the earlier turns
- the complete blocks
- the same token
- the same beta headers

This differs from an ordinary continue request, which omits `system` and `tools`. A new thread is not a chance to reconfigure the request: the limit on fields that can change when resuming applies there too.